An oncology postdoc opens the results of a tumor-versus-normal run and finds that the somatic caller reported nothing at all, even though she expected mutations in this tumor.

In nf-core/sarek, the troubleshooting advice in Anthropic's Bio-Research plugin for Mutect2 (GATK's somatic caller) returning no variants is to verify the tumor/normal pairing in the samplesheet, the CSV that lists the input files, by checking its `status` column. That added column tells the pipeline which sample is which: 0 means normal and 1 means tumor.

```csv
patient,sample,lane,fastq_1,fastq_2,status
patient1,tumor,L001,tumor_R1.fq.gz,tumor_R2.fq.gz,1
patient1,normal,L001,normal_R1.fq.gz,normal_R2.fq.gz,0
```

She should confirm that her tumor row ends in 1 and her normal row ends in 0, as in this example, where both rows belong to `patient1`.